**What to gather before routing Claude Code through Google Cloud**

Before running any setup command, make sure the Google Cloud project you plan to use has billing turned on, and look up its project ID. You also need Google Cloud's command-line tool, called the gcloud CLI, because the project and access steps use `gcloud` commands. Finally, install Claude Code. With these ready, you can begin connecting to the Google managed Claude service, Claude Models on Google Cloud (Google managed).